To have Claude watch an incident channel and begin triage immediately, a team adds Claude to that channel and tells it to do so, but some groundwork comes first. The plan must be Claude Team or Claude Enterprise. An organization owner has to help link Claude to the right connectors and GitHub repository and to set up Claude Code Remote. In the steps Anthropic engineer Sachin Malhotra published in August 2026, the owner also places Claude in the on-call Slack channel, which is done through Claude Tag.